Claude, at the time of Anthropic's case study on Bristol Myers Squibb (BMS), worked across the 30 to 40 external medical records and claims databases that BMS subscribes to. The case study reported that this cut the time to generate an answer to a real-world data question, also called a real-world evidence question, from up to two months to five minutes or less.